**Private `url` and `git-subdir` plugin sources on GitLab**

`url` and `git-subdir` are plugin source types in `marketplace.json` that can point to private GitLab code in a synced Claude organization marketplace on Team and Enterprise plans. The condition is that the plugin source is on the same GitLab host as the marketplace repository. When that host is gitlab.com, a second condition applies: the plugin source must be under the same top-level group or user namespace as the marketplace repository.